A family restaurant's online reviews average 4.4 over the past three months, down from 4.8. The owner sees a decent score and a worrying slide, and doesn't know which to believe. The growth-pulse skill in Anthropic's small-business plugin grades each separately in its customer sentiment view.

The average review score over the trailing 90 days is green at 4.3 or higher, yellow at 3.8 to 4.3, and red below 3.8. The review score trend is green when flat or improving, yellow when down up to 0.3, and red when down more than 0.3. The restaurant's 4.4 average is green, while its 0.4 decline is red. The skill's thresholds file calls these cutoffs small-business defaults that should be tuned to the owner's actual targets.